Managed Agents permission policies, the settings that govern which tool calls an agent can run, are offered on four platforms: the Claude API, Claude Platform on AWS, Claude Models on Google Cloud (Anthropic managed) and Amazon Bedrock. On each of them the status is beta and all models are covered. Amazon Bedrock comes with a caveat about defaults. There, an agent toolset or MCP toolset sent without a policy gets `auto`, or `always_ask` where `auto` isn't available.